Where does an effort level go when defining an agent in Claude Managed Agents? It belongs with the agent's model configuration, an option that was released on July 22, 2026. A developer building the request that creates the agent nests the level within the `model` object, under the field name `effort`.